**I assumed sending `"running"` back for a slow job was the whole setup for async tools. A reviewer says I'm missing a piece. What is it?**

Probably the wait tool. Async tools on the Messages API take two things:

1. Declare the wait tool in the request's `tools`. Claude calls it when it has nothing else to do or say until a result arrives, and your application answers it.
2. Answer the slow tool call with a `tool_result` block whose `status` is `"running"`. This is called a running result, and it leaves the call open.

Your application then does the work and the waiting. When the job finishes, it sends another `tool_result` block for the same call. Any result that isn't a running result is final and ends the call. Only select models support the feature.